Seven actions call for a question to the user before Claude carries them out on a managed iPhone: deleting a phone, erasing it, restarting it, updating it, removing a passcode, turning on Lost Mode and inviting someone. This ask-first behavior is a claim made in the Claude marketplace listing for the Tinyphone plugin, which keeps only chosen apps on a kid's or a parent's iPhone.